"Do I attach the condensing step to the customer's next question?" asks the builder of a garden-planning chat, whose users spend weeks discussing beds and planting dates.

With on-demand compaction, a beta Claude API feature, the answer is no. The compaction request stands apart from the conversation's turns. It carries the history as it currently is, the `compact-2026-09-04` beta header, and one parameter:

```json
"compaction": {"type": "summarize"}
```

The API then makes a single summary that covers all the messages in that request, and it produces no reply to any of them. The gardener's next question goes out afterward as a normal turn, placed after the returned `compaction` block and sent with the same header. The history must still fit the model's context window, so the app should compact before the chat outgrows it.